Summarizing Arabic documents or answering questions in Bengali on Bedrock raises a practical question: which Claude API carries the language capability there? The listed answer is the Messages API, with every Claude model covered, and it is the same whether the platform is Amazon Bedrock (bedrock-runtime) or Amazon Bedrock. Teams hoping to use Managed Agents for multilingual work will not find it listed on those two; on the AWS side it is listed for Claude Platform on AWS.